**Need an example: scan files before Claude Code edits them, block on failure, delivered from the Enterprise Admin Console.**

Add a `PreToolUse` hook, which runs before Claude uses a tool, to the Claude Code JSON in the console:

```json
{
  "hooks": {
    "PreToolUse": [
      {
        "matcher": "Write|Edit|NotebookEdit",
        "hooks": [
          {
            "type": "command",
            "command": "/opt/corp/bin/license-scan",
            "args": ["--stdin"],
            "onFailure": "block"
          }
        ]
      }
    ]
  }
}
```

The `matcher` selects Claude's Write, Edit, and NotebookEdit tools. Before any of them runs, Claude Code starts `/opt/corp/bin/license-scan` with `--stdin`, and `"onFailure": "block"` stops the change if the program fails. The program must already be installed on each computer, and the developers need Claude Code 2.1.336 or later.